Finding the top chunks for a question, 20 by default, takes a few NumPy steps in the September 2024 Claude Cookbook guide on Contextual Retrieval. The question becomes a `voyage-2` embedding from Voyage AI, `np.dot(self.embeddings, query_embedding)` gives each chunk a score, and `np.argsort(similarities)[::-1][:k]` picks the best `k`. What comes back is a list of dictionaries with `metadata` and `similarity` keys, while an empty database produces a `ValueError` instead. All of this lives in the Python method `search` of the `VectorDB` class:

```python
def search(self, query: str, k: int = 20) -> list[dict[str, Any]]:
```